Members of a climbing gym can't get route-schedule answers from Claude this morning. Overnight, an admin saw deployment secrets in a shared screenshot and revoked the root certificate on the spot. The developer wonders whether recovery needs a special playbook.

It doesn't. For a Claude Enterprise MCP tunnel whose certificate authority (CA) was revoked, follow the normal procedure for what you supplied at deployment (no certificate, a CA and its key, or a server certificate), with three changes:

* If a connect token leaked, deploy the new token first, following the steps for responding to a leaked token.
* Skip the step that revokes the old CA.
* If the procedure uses a setup token, still have an Owner revoke it and, on Helm, delete the `tunnel-setup` Secret.

Requests keep failing on any install that uses a revoked CA until an Owner adds it again or you replace it.